`anthropic-beta` is the Claude API request header that carries beta values, and a value your organization is not enabled for causes a 400 `invalid_request_error`. The message is:

```
Unexpected value(s) `<value>` for the `anthropic-beta` header.
```

A value that does not exist at all receives the identical message. Reading the text therefore does not reveal which of the two problems occurred.